Android developers debugging a Zoom Contact Center integration have a symptom-by-symptom reference covering five common failures. Behavior may differ from screen to screen; a `NoClassDefFoundError` or viewBinding error may appear; the chat or video interface may never open; SDK events may not fire; or a rejoin link may land in the browser instead of the app. Each symptom is matched to a cause and a fix in the file `partner-built/zoom-plugin/skills/contact-center/android/troubleshooting/common-issues.md`. That file belongs to the contact-center skill of the Zoom plugin, a partner-built plugin for Claude kept in the anthropics/knowledge-work-plugins repository on GitHub.